A one-time card, restricted to one merchant and one amount, lets an agent buy something without the buyer's real card number being shared, provided the payment is made by this method. The card comes from a wallet such as Link from Stripe. Approval happens in the user's Link app, and the user is shown the item and the total. Anthropic describes this as how Claude Duet, its proactive agent, handles purchases.